**`compact_20260112` for the C#, Go, Java and PHP SDKs**

`compact_20260112` is the edit, passed in a Claude API request's `context_management` parameter, that enables server-side compaction at a token threshold. It is the compaction route for the C#, Go, Java and PHP SDKs. Each of the four includes a tool runner, and the edit works with it. None of those tool runners supports `compaction_control`, the setting for beta client-side compaction, in which the SDK itself replaces the conversation history with a summary.